A wiki page titled "current setup" is how a brewery's wholesale-ordering team remembers the way its Claude Platform agents are configured. The page is usually out of date, and the team wants the configuration to sit in Git next to the application code, where changes get reviewed.

The recommended way to do this on Claude Platform is the `ant apply` command of the Anthropic CLI, `ant`. It keeps resources as version-controlled files, and it covers six kinds:

- agents
- environments
- skills
- memory stores
- vaults
- deployments

The team describes its ordering agent and the related resources in files, commits them to the repository and runs:

```
ant apply
```

Since the definitions are ordinary files, the repository history records each edit, and the wiki page no longer has to be updated by hand.